Pulling a single field out of a Claude API response in a shell script does not require `jq` when the call is made with the Anthropic CLI, `ant`. The CLI performs field extraction on its own, and the fields to keep are described with a GJSON path. The flag that accepts this path is `--transform`.